To make a Claude agent cheaper through model choice, work in a set order: establish a baseline, try a less expensive configuration, then compare what each completed task costs. The baseline for most workloads is Claude Opus 5.6. The less expensive configuration is either a lower effort level or a lower-cost model, namely Claude Sonnet 5.6 or Claude Haiku 5.5.